**I added `OTEL_LOG_RAW_API_BODIES` to our repo's Claude Code project settings and nothing changed. Why, and what will it capture when it works?**

Claude Code ignores that variable in project and local settings. Set it in your shell, user settings or managed settings to log raw Anthropic Messages API request and response bodies, which aren't logged by default. The bodies can contain the full conversation history: the system prompt, every prior user and assistant turn, and tool results. For that reason, enabling it implies consent to everything the other `OTEL_LOG_*` content flags would reveal. Claude's extended-thinking content is the exception, since Claude Code always redacts it from these bodies regardless of other settings.